**Questions and Answers on "The Adversity Feature"**

*Where does the phrase come from?*
It is the subtitle and central idea of the Adversity Response Planning skill in Anthropic's Bio-Research plugin. The skill compares the term to a "rock garden" on a mountain bike trail and asks researchers to see adversity as a chance to build skill and improve a project, not as an obstacle. Its core principle is "Capitalize on the 'adversity feature'".

*Does the skill expect trouble to be common?*
Yes. It holds that almost every project goes through an existential crisis or a sharp turn, and for that reason it calls adversity inevitable.

*Why call it opportune as well?*
The skill sees two valuable outcomes that a crisis makes possible. One is repairing the problem while upgrading the project in the same effort. The other is learning to reason your way out, which the skill ranks as the best growth opportunity.

*What attitude does it recommend?*
It contrasts two sentences under the heading of the crisis mindset. The right one is "This is the crisis I've been waiting for—don't waste it". The wrong one is "This is a disaster that delays me".

*Is there an example of a crisis improving a project?*
The skill cites a steroid receptor study as a historical case. The plan was to identify the single receptor for a steroid, but the steroid turned out to bind multiple receptors at different affinities. The question was then reframed as how a finite receptor pool senses infinite lipids. That led to a combinatorial sensing model, compared to piano chords, which the skill considers more interesting than "receptor X binds steroid Y".